Whether old reasoning lingers in the context window depends on the Claude model. Some models strip previous thinking blocks, and the Claude API drops them automatically when you pass them back. Others keep them. Controlling those earlier-turn blocks is a narrower need than the general summarizing that server-side compaction performs, and such specialized needs belong to context editing. The strategy to use there is thinking block clearing.